**Eight gatherings in seven cities**

Three gatherings were listed in Japan: a Claude Meetup in Kagoshima, another in Sendai, and a Claude Demo Night in Fukuoka. India had two, Claude for Everyone in Bangalore and the Claude Workshop "Claude AI for Creators and Filmmakers" in Bhopal. Barcelona appeared twice, with a Claude Coworking Day and with Claude & Coffee (Women in Tech) / Holiday Edition. Halifax (listed as GB) had the workshop "Make More Time To Be Human Using Claude". All eight appeared on Anthropic's Claude Community page as Claude Community Events.